**Q: Does editing a file count as a trigger for the `claude-api` skill, or only asking about the API?**

Edits count. The `claude-api` skill, the Agent Skill that hands Claude up-to-date Claude API reference material, activates automatically when you add, modify, or tune a Claude feature in a file. The features that trigger it are:

- prompt caching
- adaptive thinking
- compaction
- tool use
- batch
- files
- citations
- memory

A model reference has the same effect, so changing which Claude model a file points to activates the skill too. In practice, adding citations to an existing request or adjusting how a file uses compaction brings the skill in without you typing `/claude-api`.